**`toolName` and `input` in an MCP tool call**

`toolName` and `input` are the two fields in the illustrative MCP (Model Context Protocol) call shown in `tool-usage.md`, a reference file of the mcp-integration skill in Anthropic's plugin-dev toolkit for Claude Code. `toolName` carries the full prefixed tool name, and `input` is an object that holds the parameters. According to the reference, Claude structures this call automatically from the tool's schema and generates it internally.

```typescript
// Claude generates this internally
{
  toolName: "mcp__plugin_asana_asana__asana_create_task",
  input: {
    name: "Review PR #123",
    notes: "Code review for new feature",
    workspace: "12345",
    assignee: "67890",
    due_on: "2025-01-15"
  }
}
```